Suppose an MCP client dropped a mirrored HTTP header because its value passed a fixed size. A server or intermediary routing on that header would then be left to parse the JSON-RPC body or reject the request, which defeats the reason for exposing the value. This "counterproductive omission" is one reason a rule like "omit headers exceeding 8192 bytes" was kept out of SEP-2243 (Streamable HTTP header standardization, created 2026-02-04). The others were an arbitrary threshold, unnecessary SDK burden, and redundancy with HTTP's `413` and `431` responses. Post-finalization changes are covered by the current specification.